Players of a live trivia game get hints from Claude, and the game asks the model to skip its reasoning step before answering. The developer is moving from Claude Sonnet 5 to Claude Sonnet 5.5 and plans to change only the model ID.

Two thinking changes at the September 28, 2026 launch of Claude Sonnet 5.5 (`claude-sonnet-5-5`) could break that plan. First, turning off up-front thinking took a different value. In place of `"disabled"`, the request had to send the following, at `high` effort or below:

```
thinking: {"type": "between_tools"}
```

Effort is the parameter that controls thinking depth, so the game must keep it within that limit. Second, the thinking blocks in a response were tied to the model and the conversation. Any code in the game that carries such blocks into another conversation or to another model needs review.